Imperative/infinitive form is the writing style that the skill-development skill in Anthropic's plugin-dev plugin requires for the instructions in a Claude Code plugin skill. Instructions are verb-first and avoid the second person. The correct form looks like this:

```
To create a hook, define the event type.
Configure the MCP server with authentication.
Validate settings before use.
```

By contrast, these second-person versions are marked incorrect:

```
You should create a hook by defining the event type.
You need to configure the MCP server.
You must validate settings before use.
```